An organization that wants to see when Claude Desktop users hit their token limit can watch its collector for `custom3p_token_limit_reached`. Nothing arrives unless `otlpEndpoint` has a value and `otlpDesktopLogLevel` isn't `off`. The app began sending this in v20.12914.0 (2026-12-31), and the trigger is a user reaching the limit configured in `inferenceMaxTokensPerWindow`.